**Q: Can the HCL itself decide which profile is used?**

*Terse version: want one Anthropic provider block to use one named profile, whatever env vars exist. Possible?*

Yes. Add the `profile` argument to the Anthropic Terraform provider block. A block with `profile` set always uses that profile and disregards every other credential in the environment, including an exported `ANTHROPIC_API_KEY` or `ANTHROPIC_AUTH_TOKEN` that would otherwise win silently. This Claude API example pins an aliased block to the profile created by `ant auth login --profile admin --scope org:admin`:

```hcl
provider "anthropic" {
  alias           = "admin"
  organization_id = var.organization_id
  profile         = "admin"
}
```

Name a profile there and nothing secret. A key or token written in the provider block also lands in plan files.